Server-side fallback, client-side fallback and a hand-written retry are the three ways to get a refused Claude request answered by another model. With server-side fallback the API performs the retry, and it's the preferred option wherever it's available because one request does the job of two. Client-side fallback, in beta, moves the retry into SDK middleware. The hand-written retry, used together with fallback credit, is for applications that call the API over HTTP or whose retry behavior needs custom logic.